Night-shift staff at a warehouse report that their handover assistant, built on Claude Fable 5.2, fails on conversations begun before midnight and continued after it. Day-shift chats are fine. The code inserts today's date into the system prompt on every request.

Claude Fable 5.2 has preserved thinking, so the Claude API runs a prefix check on the thinking blocks sent back. A block's prefix is `system`, `tools`, and all earlier messages. At midnight the date string changes, and with it the prefix of the thinking already in the conversation. That thinking becomes invalid, and the next request can fail.

An append-only design solves it. The app leaves the system prompt as it was when the conversation started, old date included, and states the new date in a message at the end of `messages`, where the message then stays.